A thousand workers took part in a discovery process that the National Domestic Workers Alliance used to pin down which problem to solve. Whether the answer would even be AI was an open question early on, Ai-jen Poo told Anthropic. By her account, the logo and name were chosen by workers, who also helped shape the test questions and trained the AI from the outset. The alliance's tool is called Ask Aya.